# Customer buckets, keys and the user profile in Enterprise Frontier Safeguards

When a platform on Claude Platform offers Enterprise Frontier Safeguards (EFS) to its customers, a customer's bucket and a customer's key are each associated with that customer's user profile. Several setup failures arise around this association, and each has its own remedy.

Registration is the first point of failure. Registering a customer's bucket with their user profile ID can return `grant_required`. The platform should contact its Anthropic account team. It must not resend the registration with the user profile ID removed.

A second failure follows the deletion of a profile. If the platform deleted the customer's user profile and the bucket's activation is then refused, the registration has to be replaced. The platform deletes the bucket's registration and registers the customer's bucket again, using the customer's current user profile and a new bucket name. The customer has work to do as well, so the platform passes along the new file and commands from **Finish setup**.

Keys have a related error. Attaching a customer's key can return `key_profile_mismatch`. The field to inspect is the external key's `user_profile_id`, spelled `userProfileId` in Java, `userProfileID` in PHP, and `UserProfileID` in C# and Go. If that value is wrong or missing, and no workspace uses the key, the platform can delete the external key and add the customer's key again.

One more error appears after a workspace has received its bucket. Messages API requests may return a 503 `storage_not_ready`, and the remedy is to try again in a minute. The platform should verify the setup before it sends real traffic.